**Sorting requests before submitting a batch**

Before grouping Claude Messages API requests for batch processing, pull out any that declare the wait tool or include `status` on a `tool_result` block. Those requests belong to async tools, a feature that batches don't support, and they have to be sent on their own outside the batch. One left in by mistake produces no 400 error. It ends with an `errored` result instead.